**Does Anthropic's algorithmic-art skill give Claude any guiding principles, or does it just say "make generative art"?**

It gives six. The algorithmic-art skill, in Anthropic's anthropics/skills repository on GitHub, has Claude first write an "algorithmic philosophy," a written generative aesthetic movement that is then expressed as p5.js code. For that document the skill lists these essential principles:

1. Algorithmic philosophy
2. Process over product
3. Parametric expression
4. Artistic freedom
5. Pure generative art
6. Expert craftsmanship

The first principle describes the job as creating a computational worldview to be expressed through code. The other five cover where beauty comes from, how ideas are communicated, how much room the implementer gets, what kind of art is wanted and how refined the final algorithm must feel.